`depl_` is the ID prefix of a deployment object, the response to creating a scheduled deployment in Claude Managed Agents (beta). Besides `id`, the object has fields such as `status`, `paused_reason` and a `schedule` that includes `last_run_at` and `upcoming_runs_at` next to the cron settings.

```json
{
  "id": "depl_01xyz",
  "status": "active",
  "paused_reason": null,
  "schedule": {
    "type": "cron",
    "expression": "0 20 * * 5",
    "timezone": "America/New_York",
    "last_run_at": null,
    "upcoming_runs_at": ["2026-05-09T00:00:00Z", "2026-05-16T00:00:00Z", "2026-05-23T00:00:00Z"]
  }
}
```